**How to remove session dependence from an MCP server**

These steps follow SEP-2567 (created 2026-03-11), the proposal that removes sessions from the Model Context Protocol (MCP). The percentages come from its automated survey of 1000 randomly sampled open source MCP server repositories.

1. **Search the transport setup for `sessionIdGenerator`.** If the code sets it and never reads the resulting ID, delete that single constructor option. This described 2.8% of the surveyed servers.

2. **Look for `Map<sessionId, Transport>`.** That routing map is TypeScript SDK boilerplate, found in 3.5% of the sample, and a sessionless SDK transport does away with it.

3. **Find application state keyed by session.** The survey placed 2.5% of servers here. Rekey the state on the auth principal, or use an explicit handle, which is an ID that a tool returns and later tools take as an argument:

   ```text
   create_basket()          -> basket_id
   add_item(basket_id, ...)
   ```

   Nothing is lost in the move. A session gives one scope per connection, and one ID created at the start of the conversation expresses the same thing. Further IDs give further scopes, each shared or isolated on its own.

4. **Inspect the authentication code.** In 0.5% of servers the session served as an auth binding, through JWT claims or a PKCE verifier keyed on the session. Substitute a server-generated nonce or the token subject.

5. **Do not wait for an opt-in session mode.** SEP-2567 declined to keep one. Its reasons include that session-scoped state in the spec steers server authors toward it for workflows that explicit IDs handle better, and that each protocol concept adds something SDK authors must implement, documentation must cover and new users must learn.